The CTO of a ten-person startup has her engineers using Claude Code through the company's Claude Console account, where usage is billed per token. She has three questions: what has been spent, how to stop it from running away, and who is using the most.

With the Claude Console (API) setup, each question has its own place. Claude Code spend is shown on the Console Cost page. Caps come from spend limits, which exist for the organization and for workspaces. Per-user numbers come from the Console dashboard or from the Claude Code Analytics API. In practice she opens the Cost page to see the spend, sets an organization or workspace spend limit to bound it, and checks the dashboard or the Claude Code Analytics API to break usage down by engineer.